Auto-merging became the expectation at Spotify once the company began automating pull requests: teams were told that most such changes would be merged without their ever seeing the PR. Niklas Gustavsson, Spotify's Chief Architect and VP of Engineering, said this meant building much better test automation so the software could survive those changes. Agents can now use the same verification that was already in place. Spotify is still improving it, he said, because it is one of the most important aspects of making agents effective and of feeling comfortable throwing them at source code.